**We store Claude requests as JSON and load them back into `MessageNewParams`. After re-marshaling, a few things are gone and nothing errored. Aren't Go structs supposed to round-trip?**

These ones don't fully. In the Anthropic Go SDK, parameter types (those with `Param` in the name, like `MessageNewParams` and `ToolUnionParam`) are built for outgoing requests only. They marshal to JSON correctly, but an unmarshal followed by a marshal can silently drop values, including:

- keys that the struct has no definition for
- unknown variants of most unions
- explicit nulls on fields whose type isn't `param.Opt[T]`

For a lossless rebuild of `MessageNewParams`, call `UnmarshalJSON` and then attach the original bytes with `param.SetJSON`, available in SDK v1.20.0 or later.